Reading the outcome of a kept-thinking test on Claude Fable 5.1 comes down to two cases. In the failing case, the request sent after compaction (Claude API beta) is rejected with status 400. The text says the block is bound to a different conversation, and its opening path points to the first thinking block that didn't pass. In the passing case, the status is 200 and `input_transformations` has no entries. These outcomes assume the request set `prefix_mismatch_behavior` to `"error"` under `thinking.block_binding`, with the header `thinking-binding-controls-2026-08-01`.